Version 5.x support in Claude Managed Agents (beta), the pre-built harness for running Claude autonomously, spans thirteen models in five families:

| Family | Model IDs |
| --- | --- |
| Fable | `claude-fable-5-2`, `claude-fable-5-1`, `claude-fable-5` |
| Mythos | `claude-mythos-5-2`, `claude-mythos-5-1`, `claude-mythos-5` |
| Opus | `claude-opus-5-6`, `claude-opus-5-5`, `claude-opus-5` |
| Sonnet | `claude-sonnet-5-6`, `claude-sonnet-5-5`, `claude-sonnet-5` |
| Haiku | `claude-haiku-5-5` |